HTTP 401 with 'Invalid webhook signature' is what a request gets when processing throws an error that mentions 'signature'; other errors get HTTP 500 carrying the error message. An event type the code does not recognize is not treated as a failure: it is logged and answered with a 200.

```javascript
default:
  console.log('Unsupported event:', event);
  return res.status(200).json({ success: true });
```

These response rules belong to the basic handler for Zoom Team Chat webhooks in the Zoom plugin's Webhook Architecture guide.